Contact with untrusted documents is confined to a single tier in Anthropic's Statement Auditor managed-agent template (`statement-auditor`, in anthropics/financial-services), where generated LP (limited partner) statements count as untrusted. That tier is given just two tools, `Read` and `Grep`, so it lacks the `Write` and `Edit` tools that the template assigns elsewhere. No connector is attached to it either. The tier with this narrow setup is named `statement-reader`.